**How do I opt out of error reporting in Claude Code, and how do I undo it later?**

Give the environment variable `DISABLE_ERROR_REPORTING` any non-empty value; `1` is the usual choice. To apply it every time `claude` runs, put it under the `env` key in `~/.claude/settings.json`:

```json
{
  "env": {
    "DISABLE_ERROR_REPORTING": "1"
  }
}
```

Undoing it takes more care than with most on/off variables. Changing the value to `0` or `false` still opts you out, since those are non-empty values. Error reporting resumes only when the variable is unset. With a settings file, that means removing the entry, and the removal takes effect the next time you launch `claude`.